**Anthropic's inbound sales, before and after the buying agent**

Inbound sales means handling the people who come to a company asking to buy. Anthropic once handled them through a Contact Sales form and later added a buying agent, an opt-in chat built on Claude Managed Agents (beta). Carl Johnson, a sales development leader at Anthropic, compared the two in his September 30, 2026 article. The comparison below reflects his account.

| Aspect | With the old contact form | With the buying agent |
|---|---|---|
| Nature of inbound | A queue the team couldn't keep up with | A conversation any buyer can start at any hour |
| Leads reaching reps | Routed from a submitted form | More informed |
| Conversion of leads to sales opportunities | The baseline | More often than with the form |
| Time to close | The baseline | About five days faster |
| Emails for inside sales rep Ojas to close a deal | About 10 | About six |

Johnson singled out the middle three rows together. Better-informed leads, a higher rate of conversion into opportunities and closing roughly five days sooner were, in his judgment, the most impactful change the agent brought to the sales organization.

The last row has a narrower scope than the others. It comes from a single person, Ojas, whose email exchanges per closed deal fell from around 10 to around six.

The first row is Johnson's summary of the whole shift. He wrote that inbound had been a queue "not long ago," and he added that reps now spend their time more efficiently.